**Downgrading an org admin to Workspace User in production only**

*Our CTO is an organization admin on Claude Platform and asked me to make him a plain Workspace User in the production workspace so he can't change things by accident. I've done per-workspace role edits plenty of times, but can I do this one?*

Not while he remains an organization admin. Workspace roles of organization admins and billing members can't be changed as long as they hold those organization roles, and they can't be removed from a workspace either. A single exception exists: a billing member can be upgraded to Workspace Admin. That doesn't help with a downgrade for an admin. To alter his workspace access in any other way, change his organization role first.